Manifold, whose stated mission is to power faster, leaner life sciences, builds AI agents with Claude. The company says on Anthropic's Claude for Life Science Teams page that building with Claude has enabled it to develop agents that "translate questions in the semantic space of scientists to execution in the technical space of specialized datasets and tools."